`stream` is off limits inside a request submitted to Claude's Message Batches API, the asynchronous endpoint at `POST /v1/messages/batches`, which means that streaming is unavailable for batched work. Two more parameters, `speed` and `fallbacks`, can't be set in a batch request either. `max_tokens` can be set, for example to `16000`, but the particular value `max_tokens: 0` is not allowed.